# Prompt review: a system prompt for the agent-sdk-workshop SRE agent

A participant in the SRE / Incident Response Agent breakout of Anthropic's `agent-sdk-workshop` repository submitted a revised system prompt for the checkout incident. The revision deletes the starter prompt's output template and adds these two lines:

```text
Always establish a timeline before hypothesizing. What happened, in what order?
When in doubt, suspect the most recent deploy.
```

**On the first line.** This is the workshop's suggested wording for forcing timeline-first reasoning. The mock data gives it material to work with, because the alerts include the timeline "deploy at 11:42 → error spike at 12:03".

**On the second line.** The workshop suggests this sentence to bias the agent toward deploys. Check that the report also cites the metrics, where `query_metrics` generates plausible time series with an anomaly deliberately placed in `checkout/error_rate`.

**On the deleted template.** The starter system prompt structures the output into four parts: IMPACT, TIMELINE, HYPOTHESIS and NEXT STEPS. Removing the template is a suggested experiment, meant to show whether the output gets muddier. Since this revision makes three changes at once, the effect of the removal is hard to isolate, so the reviewer asked for a separate run with the template kept.

**Acceptance criterion.** The incident is designed to have a solution that runs from the deploy to the error spike, then to runbook RB-001, and ends in a rollback recommendation. The prompt succeeds if the agent finds and commits to that path. It falls short if the agent hedges with "could be many things."